**Linking a pull request or ticket to a Linear issue**

A GitHub pull request can be tied to a Linear issue with the typed link `attachmentLinkGitHubPR(issueId, url)`, and `attachmentLinkGitLabMR`, `attachmentLinkSlack` and `attachmentLinkZendesk` are among the other typed links. For a general external URL, `attachmentLinkURL(issueId, url, title)` is the short form of `attachmentCreate`. Creating an attachment a second time with the same URL on the same issue updates it, since `url` is unique per issue. Attachments are found by URL with `attachmentsForURL(url)` or by ID with `attachment(id)`. Anthropic's linear-api skill in claude-tag-plugins documents this for Linear's GraphQL API.

```graphql
attachmentCreate(input: {issueId, title, subtitle, url, iconUrl, metadata})
```